Greptile is an AI-powered code review agent, meaning a tool that reviews code automatically and leaves feedback on it. It integrates with two code hosting platforms, GitHub and GitLab. On the claude.com plugin marketplace, Greptile has a listing as a plugin that makes its reviews available from inside Claude Code. The listing describes it in short form as an "AI code review agent for GitHub and GitLab."